**Reviewing a PR that points `ANTHROPIC_IDENTITY_TOKEN_FILE` at the IRSA token. Approve?**

*The author says the pod already has a signed JWT at `AWS_WEB_IDENTITY_TOKEN_FILE`, so a second volume is wasted YAML.*

Request changes. The file at `AWS_WEB_IDENTITY_TOKEN_FILE` is injected by IAM roles for service accounts (IRSA) and carries `aud: sts.amazonaws.com`. Its job is AWS role assumption and AWS API calls. It is not the token for the Claude API's Workload Identity Federation exchange.

The EKS pod needs a separate projected service-account token whose audience is `https://api.anthropic.com`, mounted at a dedicated path. For example, mount the projected volume at `/var/run/secrets/anthropic.com` and set `ANTHROPIC_IDENTITY_TOKEN_FILE` to `/var/run/secrets/anthropic.com/token`. The IRSA token stays where it is and keeps serving AWS calls.